**If the operator controls the log, what stops it from quietly deleting an entry?**

*Skeptical here. Anthropic runs the Access Transparency log and also signs it.*

The technique makes tampering detectable. In a transparency log, entries are only ever appended, and each time the log grows its operator signs a checkpoint: a short statement that commits to every entry so far through a Merkle tree hash. If you keep a checkpoint, you can later demand proof that the current log still holds everything it covered, unchanged and in the same order. Deleting or rewriting an entry cannot escape a verifier who kept a checkpoint covering that entry. Certificate Transparency and the Go module checksum database rest on the same technique. Anthropic's Access Transparency log, in beta, applies it to your organization's events.